**New to Rust here. What do I need installed to call the Claude API, and is there a blocking client so I can skip async?**

No blocking client exists: the Claude API Rust SDK, currently in beta, is async only. Your machine needs Rust 1.94.1 or later and a C compiler. Add the `anthropic` crate along with `tokio`, which runs the async code:

```bash
cargo add anthropic
cargo add tokio --features macros,rt-multi-thread
```

If your program will call the Admin API, enable one more feature on the crate:

```bash
cargo add anthropic --features admin
```